A photographer's studio manager thinks the draft copyright complaint looks long and asks the studio's lawyer whether a paragraph or two can be cut to keep it friendly.

The `/ip-legal:takedown` skill, part of the ip-legal plugin in Anthropic's anthropics/claude-for-legal repository, gives a reason for caution. It notes that DMCA §512(c)(3), which governs takedown notices, and §512(g)(3), which governs counter-notices, are element-by-element statutes. In its words, "every required element must be present or the notice is defective."

The rule applies to a notice drafted with `/ip-legal:takedown --send` and equally to a counter-notice drafted with `/ip-legal:takedown --counter`. A cut that removes even one required element makes the document defective, so the lawyer checks each proposed deletion against the statute's elements. On the receiving side, the skill's `--respond` mode lists defects among the things it assesses.